`entra_sso=1` is one of two conditions for delivering OpenTelemetry collector keys as ID token claims in a direct-provider deployment of Claude for M365, the Claude add-ins for Excel, PowerPoint, Word, and Outlook. The other is that the add-in signs in through your own Entra app registration. When `otlp_headers` holds a credential, leave it out of the claims, because other users can likely read extension attributes. Deliver it through a bootstrap endpoint instead.